**An old tutorial says to put `allowedTools` and `env` in `.claude.json`. I did that and nothing happens. Why?**

The tutorial describes options that Claude Code has since dropped. Version 2.0.8, released on October 4, 2025, removed four deprecated `.claude.json` config options: `allowedTools`, `ignorePatterns`, `env` and `todoFeatureEnabled`. Its instruction was to configure these in `settings.json` instead, so that is where your configuration should go.

Other changes in 2.0.8 included an updated default Sonnet model on Bedrock, `global.anthropic.claude-sonnet-4-5-20250929-v1:0`, and drag-and-drop support for files and folders in the IDE chat.